The NVIDIA BioNeMo Agent Toolkit, a plugin in the Claude plugin marketplace, spreads its skills across several kinds of biomolecular research work. According to its listing on claude.com, the areas are structure prediction, docking, genomics, model fine-tuning and inference, simulation, and workflow validation. NVIDIA BioNeMo made the plugin.